**Calling `resources/read` for an MCP App UI**

`resources/read` is the MCP method that returns a resource by URI, and it is how an MCP Apps host fetches the HTML for a tool's interactive UI. To make the same call by hand, POST the request to the server's MCP endpoint with the `ui://` URI in `params.uri`, setting `Content-Type: application/json` and `Accept: application/json, text/event-stream`. For the quickstart server's dice view:

```bash
curl -sS -X POST http://localhost:3000/mcp \
  -H 'Content-Type: application/json' \
  -H 'Accept: application/json, text/event-stream' \
  -d '{"jsonrpc":"2.0","id":4,"method":"resources/read","params":{"uri":"ui://quickstart/dice"}}'
```